**A contractor team gets a Claude Tag Bundle for three months, then I remove it. What should my script save on day one?**

Save two IDs: the Bundle's `capp_` ID and the Bundle target's ID. A Bundle is a named set of access, and a Bundle target is one attachment of it to a Slack channel or workspace. The attach call returns the target, whose ID looks like `btgt_...`. In Python it is `target.id`:

```python
client = anthropic.Anthropic()

target = client.beta.organization.claude_tag.bundles.targets.create(
    "capp_011CZkZjLP1cWxj5EtMmdgbq",
    target={
        "type": "slack_channel",
        "slack_channel_id": "slch_011CZkZmRt4vNq8sHbYw2KdX",
    },
)

print(target.id)
```

Detaching later requires both IDs together. The Claude Tag API is in beta and available to Claude Enterprise organizations only.